**`thread_fingerprint_mismatch` (400)**

`thread_fingerprint_mismatch` is the `error_code` that the Claude Messages API returns, with status 400, when a fixed field in a request differs from the value stored with a message thread. A message thread (beta header `message-threads-2026-08-12`) is a conversation held on the server, and its fixed fields are request fields that must stay the same across its turns. The error message names the fields that differ. Either keep those fields as they were, or start a new thread in order to change one.